**Q: Surely a Spotify team still reviews every automated PR before it merges into their code?**

Mostly not. When Spotify started automating pull requests, it changed expectations for the teams that own its components: they might no longer be in the loop, and most automated changes would be auto-merged without the team ever seeing the PR. Niklas Gustavsson, Spotify's Chief Architect and VP of Engineering, said this required building much better test automation so that all the software could survive such changes.

That work now carries over to agents, which use the same verification Spotify already had in place. Gustavsson said Spotify is still improving its test automation, because it is one of the most important aspects the company has found for making agents effective and for feeling comfortable letting them work on its source code.